**Q: I figured sort direction always defaults to ascending, but ordering skills by user count gave me the biggest first. What's the rule?**

The default depends on the field. On the Claude API's `GET /v1/organizations/analytics/skills` (Claude Enterprise plan), `order` is `asc` or `desc`. It defaults to `asc` for the endpoint's sort column, `skill_name`, and to `desc` when `order_by` names a metric, which produces a top-N ranking. To see the smallest first, set it explicitly:

```http
GET /v1/organizations/analytics/skills?date=2026-03-10&order_by=distinct_user_count&order=asc
```

`order` applies to `order_by`, or to the default sort field when `order_by` is omitted. Sending `order` without `order_by` returns a 400 if the request has `group_by[]` or a filter on `product`, `rbac_group_id` or `user_id`, and sending `order_by` in those requests does too.